**Q: I'm building a custom role for our platform engineer on Claude Enterprise. I went through every area on the Permissions tab and can't find the one for API keys or the Claude Console. Which permission am I missing?**

There isn't one. Admin permissions, the areas such as Billing or Privacy that a custom role can view or manage, don't cover API key management, workspace settings, or Claude Console administration. The same goes for Compliance API settings and security-key administration. All five remain available only to Owners and Primary Owners, even when a member holds admin permissions. Your engineer's custom role can still handle areas like Identity & Access or Libraries, but key and workspace tasks need to go to an Owner or Primary Owner.